`deployment.archived` is a Claude Managed Agents webhook (beta) that fires when a deployment is archived, either directly or because its agent was archived. Deleting the agent instead of archiving it follows other rules. A scheduled deployment is then archived at its next scheduled run, and a deployment without a schedule is not archived automatically.